After joining two specialist agents in a bike shop's support system, Lena has a long, messy list of functions. Two of them call the same service, and one always feeds its result straight into another.

The merge step in Anthropic's single-agent-loop-kit gives three rules for combining the tools of the merged pair. First, remove duplicate wrappers around the same API, so Lena keeps one of her two overlapping functions. Second, if one tool's output is always the other's input, write one tool that does both lookups and returns both results. That turns her always-chained pair into a single call. Third, group tools by what the user wants, not by API, so the list follows the customer's requests instead of the layout of the back-end services.